The baseline check for the MCP (Model Context Protocol) chatbot starter project in Claude Academy's course "Building with the Claude API" is a question whose answer can be verified on sight. At the chat prompt, type something like "what's 1+1?". The appearance of a reply is not enough to pass the check: confirm that the answer is actually 2. A correct reply proves that three things work, namely the Anthropic API key, the installed dependencies and the chat loop.